**"They never got my invitation" for a Claude artifact**

A missing invitation isn't explained by the recipient lacking a Claude account, because people without one can still get the email, though they need an account to accept. The causes to consider are a daily sending limit that has been reached, a previous message to that address that bounced, or the recipient having unsubscribed. This applies to email invitations for Claude artifacts, the beta sharing option on Pro, Max, Ultra, Team, and Enterprise plans.